Open fraud findings about payees, meaning the people a user pays, are among the things Claude can be given read access to in Orla's books. Two requirements go together: the space has to be a business space, and it has to have counterparty monitoring. Where both hold, the findings are readable through the Orla connector listed in the Claude marketplace, alongside the rest of the bookkeeping data it exposes.